Teams that want Claude Code's plan files to stay within their repository can say so in the shared settings they commit. A relative path such as `./plans` does it, and everyone who clones the repository receives the file containing that choice. The line to add to `.claude/settings.json` is `"plansDirectory": "./plans"`.